Tomasz keeps a Linux workstation in his lab and has a service manager start `claude remote-control` there, so that his Claude Code sessions stay reachable through Remote Control. He wants the command started again whenever it stops, and he has been planning a wrapper script that guesses why it ended.

Exit statuses make the wrapper unnecessary. Claude Code 2.1.325 (November 13, 2026) changed `claude remote-control` to exit with status 4 when it stops by itself and with status 69 when it can't register, so that a service manager can start it again. Single-session runs were the exception: they still exited 0.

Tomasz runs `claude --version` to confirm that he has 2.1.325 or later, then tells his service manager to restart the command on statuses 4 and 69.